**The `tunnel-client` service in the MCP tunnel Compose file**

`tunnel-client` is the client service of a Claude Enterprise MCP tunnel stack under Docker Compose. It runs `connect` with its config file, receives `TUNNEL_ID` in its environment, and mounts its config and connect token read-only. Its `depends_on` entry makes Compose stop the client before the proxy and restart it with the proxy.

```yaml
    command: ["connect", "--config=/etc/tunnel-client/config.yaml"]
    environment:
      TUNNEL_ID: ${TUNNEL_ID:?}
    depends_on:
      mcp-proxy: {condition: service_started, restart: true}
    volumes:
      - {type: bind, source: ./config/tunnel-client.yaml, target: /etc/tunnel-client/config.yaml, read_only: true, bind: {create_host_path: false}}
      - {type: bind, source: ./data/connect-token, target: /etc/tunnel-client/connect-token, read_only: true, bind: {create_host_path: false}}
```